**Full-subject allowlists on a Claude Tag authorization server**

A list of full subjects is the stricter form of subject checking for an authorization server connected to Claude Tag: where your use case allows, accept only the complete `sub` values of your own agents. An agent is Claude's identity in one Slack channel. Before adding one, confirm that its subject starts with your organization's **Subject prefix**. The list needs upkeep, because agent IDs change when a Slack channel is deleted and recreated, and can change when a channel is shared with another workspace in your Enterprise Grid or stops being shared.